Plugins in a home-automation voice hub each register their own tools, and they finish loading in a different order after every restart. The hub's developer turned on prompt caching with the Claude API, yet responses are no faster or cheaper after a restart, even though the set of tools is the same.

Prompt caching cuts latency and cost only when the beginning of the prompt is byte-for-byte identical to a recent request. The same tools in a different order do not meet that condition. A timestamp interpolated into the system prompt or an edit to an earlier message has the same effect, and all three can invalidate the cache silently.

The fix is to send the tools in one fixed order. To confirm the cause first, the developer can use cache diagnostics: include the `diagnostics` object on each request, with the previous response's `id` as `previous_message_id`, and read where the requests diverged.